If an Update Workspace request that sets a new name is rejected on Claude Platform, the ID may belong to the one workspace whose name is fixed. That workspace cannot be archived or deleted either, and every organization has it. Passing its ID to Get Workspace with an Admin API key returns `"name": "Default"`, which identifies it as the organization's default workspace.